**Two Closing Instructions in canvas-design, Compared**

Anthropic's canvas-design skill, in the file skills/canvas-design/SKILL.md of the anthropics/skills repository on GitHub, instructs Claude in making posters and other static art. Its instructions close with two parts that pull in different directions: one about polishing a page that exists, and one about making further pages.

| | "FINAL STEP" | "MULTI-PAGE OPTION" |
|---|---|---|
| What prompts it | Feedback the skill says the user has already given | A request for additional pages |
| Guiding image | A piece about to be displayed in a museum | A whole coffee table book waiting to be filled |
| Stance on new material | Stop before calling a new function or drawing a new shape | Exercise full creative freedom on the next pages |

The museum image comes from words that the skill attributes to the user. Claude is told that the user already judged that the work "isn't perfect enough" and that it must be pristine, a masterpiece of craftsmanship. That framing leads into a refinement pass in which restraint is the rule. If Claude's instinct while refining is to reach for a new function or a new shape, the skill has it stop and ask instead, "How can I make what's already here more of a piece of art?"

The coffee table book image changes how the first page is seen. For multi-page work it becomes one page among many still to come. The skill wants the later pages to be unique twists on the original and memories of it, and it asks that they "almost tell a story in a very tasteful way."